Mei, a solo app developer, spent the morning coding with Claude Code and the afternoon iterating on mockups linked to her large repository. Now she can't continue the mockups, and the separate weekly design allowance she remembers is nowhere to be found.

Claude Design previously had its own weekly allowance. All of its activity now counts toward her plan's shared limits. Design work draws from the same pool as the rest of her work with Claude, including Claude Code, so her morning and afternoon both used it. Complex projects with large codebases or many iterations consume more usage.

Once she reaches her usage limits, Claude Design is unavailable until they reset. The exception is usage credits: if Mei has enabled them, she can keep working after reaching her included limits.